**Q: Who decides whether an official MCP SDK moves up or down a tier? Do the Core Maintainers sign off on each one?**

No, Core Maintainer approval is not needed for an individual tier change. The MCP SDK Working Group operates the SDK Tiering System for the official Model Context Protocol SDKs: it reviews requests for tier advancement, applies the relegation criteria, and maintains the published tier assignments. Advancing or relegating a particular SDK is decided by working group consensus.

Core Maintainers come in when the rules themselves change. Altering the tiering criteria takes two steps: the SDK Working Group first reaches consensus, and the Core Maintainers then approve the change.